**Writing `plugin.json` for a Claude Code plugin. Which fields are mandatory, and is there any point in setting a version?**

Only `name` is required in the manifest at `.claude-plugin/plugin.json`, which is itself an optional file. The name acts as a namespace: the plugin's skills run as `/plugin-name:skill-name`. With `"name": "svg-splitter-review"`, a skill is invoked as `/svg-splitter-review:<skill-name>`, which keeps it from colliding with anyone else's skills.

Set a version too, such as `"version": "0.1.0"`, and treat the plugin like any other dependency. Versioning is what makes updates and version tracking work across your team.